Diego is writing an internal dashboard for his hospital network's engineering team. While sketching the data model for roles in their Claude organization, he needs to decide how many kinds of role origin his code should branch on.

The Claude API's beta RBAC Roles reference settles it with a type named `BetaRBACRoleSource`. It is a union, meaning a value takes one of several listed shapes, and here there are exactly two:

```
BetaRBACRoleSource = BetaRBACRoleSourceBuiltIn or BetaRBACRoleSourceCustom
```

So Diego plans two branches, one for `BetaRBACRoleSourceBuiltIn` and one for `BetaRBACRoleSourceCustom`. The type belongs to the same beta reference as the endpoints that list roles (`GET /v1/organizations/rbac_roles`) and retrieve one by ID (`GET /v1/organizations/rbac_roles/{rbac_role_id}`).